**Claude never asked about the website**

A graduate student named Anil built an MCP App that shows his lab's sample-tracking website inside Claude. He added the connector himself by URL and expected Claude to ask him to allow the site's origin. No request came, and the app's view opened without the website.

The browser's developer console on the Claude page has a line that begins with `[mcp-ext-apps-host]`, names `frameDomains` (where the app declares origins), and contains:

```
Not among the sites that Claude allows this connector to show
```

For a custom connector, meaning one that a user adds to Claude by URL, this wording has two possible meanings. Embedded sites aren't available for custom connectors where the view opened, or the connector doesn't count as custom. The first is a real possibility for Anil, because the feature reaches a limited set of organizations and isn't offered in every conversation.